`this machine's managed settings:` is the phrase near the end of the error that `claude plugin eval` gives when a managed settings key makes Claude Code refuse a shell grant; the key itself follows it. The per-run progress line cuts that ending off. Without `--json`, read the key in the summary table's `NOTES` column, as in `sandbox.enabled is false`. Under `--json`, read it from the run's `error` field in the JSON result. Plugin evals require v2.1.269 or later.